# How you sign in, and what Claude Code 2.1.347 changed for you

Several additions in version 2.1.347 of Anthropic's Claude Code apply to one kind of sign-in or plan. The table compares them.

| Situation | What 2.1.347 added | Condition or detail |
|---|---|---|
| Signed in with an API key or a Console account | `/desktop` and `claude --desktop` | `/desktop` asks before it copies the session to Claude Desktop |
| On a paid Claude plan | `/eval-builder` | Beta; tests `/code-review` on past pull requests to see whether a `REVIEW.md` change helps |
| At a company that uses device management | Sign-in through the company's identity provider | `inferenceIdpOidc` and `ANTHROPIC_BASE_URL` are set in managed settings |

The company route removes one piece of setup. Once both values are in managed settings, people sign in through the identity provider with no `apiKeyHelper` script.

Signing out changed as well. Both `/logout` and `claude auth logout` now ask MCP servers, the outside servers that supply Claude Code with tools, to revoke recently used logins where that is possible. The effect can reach past the current machine, since some servers also sign you out on your other computers. When revocation doesn't succeed, a warning added in the same release names the MCP server logins that could not be revoked.